A print shop's job-tracking program is an old desktop application with no API, so an agent enters orders by viewing the screen, clicking and typing. The developer wants a newer model and needs to know whether the existing tool definition survives.

This is computer use, and the agent declares the earlier `computer_20251124` tool. The newer option is the `computer_toolset_20260801` toolset. What each model requires:

- **Claude Opus 5.5** needs `computer_toolset_20260801`.
- **Claude Sonnet 5.5** needs `computer_toolset_20260801` on the Claude API and Google Cloud.
- **Claude Opus 5.6 and Claude Sonnet 5.6** don't support `computer_20251124` on any platform, including Amazon Bedrock.

Hosting the agent on Amazon Bedrock is therefore no way to keep the old tool with a 5.6 model. The developer should plan on replacing `computer_20251124` with the toolset as part of the upgrade.